**Is there any reason to log retries that eventually succeeded?**

*Our Claude app eval retries on 429s, and once a call succeeds we save the result and forget the rest. The final answer is all that gets graded, so who cares how many tries it took?*

Anyone who compares the run with the invoice will care. Your runner executed more attempts than it scored, and at present the bill is the only place where that difference shows. It should be readable from the eval's own data.

Store the retry count with each attempt. With that number saved, attempts run and attempts scored can be compared directly from the results. For attempts that never produced a scorable output, such as an API error that persisted after retries, the line in the `errors.jsonl` sidecar carries the retry count too.